**Continuing a response that stopped at a limit: resumption in the Anthropic Python SDK**

Version 2.25.0 of the Anthropic Python SDK, released on 2026-12-22, added support for resumption, a beta feature for continuing a response that stopped at a limit. A caller turns it on in two steps: it sends the `resumption-2026-10-08` beta and it enables `resumption`. The same changelog entry introduced server timeouts, where `server_timeout_minutes` sets how long the server works on a request. Two related additions shipped in that release: a middleware class named `BetaAutoResumeMiddleware`, and the ability of threads to resume a turn from its token.

Resumption also changed what a stream can contain. Version 2.25.0 taught the streaming code to handle incomplete blocks and replayed output. In the beta types, the `content_block_stop` event has a `content_block` field, and that field gained one more possible type, `BetaIncompleteContentBlock`. The field takes this type when a block was cut off while `resumption` was enabled. A stream consumer that enables resumption therefore cannot treat every `content_block_stop` event as the end of a finished block.

A third change concerns `stop_details`. In the beta types, 2.25.0 turned `stop_details` into a union, meaning that it can hold one of several types, and added `schema_enforcement_failed` to those types. A refusal is one member of the union, so code must check the type of `stop_details` before it reads a refusal's fields. The name `schema_enforcement_failed` had appeared one day earlier as a stop reason, in version 2.24.0 of 2026-12-21.